**Reading the API response of a trigger operation (TypeScript Agent SDK)**

To see how the API answered a trigger operation, an app built on the Claude TypeScript Agent SDK inspects two required values in the tool result: the numeric `status` and the response body, delivered as a string named `json`. A `summary` string may come along but is not guaranteed. Together they form `RemoteTriggerOutput`, which is what the `RemoteTrigger` tool returns.

```typescript
function logTrigger(output: { status: number; json: string; summary?: string }) {
  console.log(output.status, output.summary ?? output.json);
}
```